**Q: I removed two people from our Claude Team plan, so we should be down two seats. Why is the total unchanged? And if one comes back, is her history gone?**

Removing people and reducing seats are separate actions. On Claude Team and Enterprise plans, a removed member loses access to the organization immediately, and the seat they held opens up for someone else. The plan's total seat count doesn't shrink automatically, so you now have two seats free to assign.

Her history isn't lost. If you add her back later with the same email address she used before, her account history is maintained.